During a quarterly firewall cleanup, a network engineer finds two rules opened for Claude Desktop that show no recent traffic: `a-cdn.anthropic.com` and `a-api.anthropic.com`. She wants to know whether deleting them will break anything in the company's third-party (3P) deployment.

She may drop both. Claude Desktop v2.16120.0, released 2026-09-29, removed the two hosts from the network requirements list, where they had appeared under nonessential telemetry. The app has not contacted them since version 2.110.0, which accounts for the quiet logs on computers running that version or later. Firewall allowlists no longer need them. There is no urgency either way, since leaving the entries in place is harmless, and she can fold the removal into her next scheduled change.